**I read that self-hosted Managed Agents has an exception for data retention. Is there a matching exception for HIPAA?**

There isn't one. Claude Managed Agents, currently in beta, is not eligible for HIPAA, and that status applies to all Managed Agents sub-features. Self-hosted workers, the processes that claim sessions and run tool calls on your own infrastructure, are among those sub-features and are ineligible too.

The exception you're thinking of concerns zero data retention (ZDR), which is a separate status. Managed Agents is not ZDR eligible except for self-hosted Managed Agents under Legacy ZDR. That carve-out doesn't extend to HIPAA, whose status stays "Not eligible" whether or not you host the sandboxes yourself.